**Question: Who decides how deeply Claude looks at our pull requests? Is it one setting for everyone?**

In Claude Code Review, that setting is the review level. It controls how thorough each review is, and a more thorough review costs more. An Owner or Claude Ship admin of your Claude organization sets it in **Organization settings > Claude Ship** on claude.ai.

It isn't limited to a single value. The admin picks one default level for the whole Claude organization, then overrides it for individual repositories where needed. You could leave most repositories on the organization default and give one repository a more thorough level, accepting the higher cost for that repository's reviews.